Leaving 4.x models aside, five Claude families offer a choice for an agent that reasons between tool calls on Claude Platform. Haiku has one entry, `claude-haiku-5-5`. Sonnet has `claude-sonnet-5`, `claude-sonnet-5-5` and `claude-sonnet-5-6`, while Opus has `claude-opus-5`, `claude-opus-5-5` and `claude-opus-5-6`. Fable contributes `claude-fable-5`, `claude-fable-5-1` and `claude-fable-5-2`. Mythos has the most, with `claude-mythos-preview`, `claude-mythos-5`, `claude-mythos-5-1` and `claude-mythos-5-2`. All fourteen are supported by Anthropic's tutorial on thinking across tool calls.